**Unrestricted or limited networking parameters for a vault credential**

Networking parameters for a Managed Agents vault credential in the beta Claude API come in two variants, an unrestricted one and a limited one. The unrestricted variant has the type `BetaManagedAgentsUnrestrictedCredentialNetworkingParams`, while the limited variant has the type `BetaManagedAgentsLimitedCredentialNetworkingParams`. Either of them is a valid value for the union that joins the pair, which is called `BetaManagedAgentsCredentialNetworkingParams`.